`custom-connector` is the route that the Claude for Manufacturing plugin names for cases where a plant genuinely wants a write path into its SharePoint or BI dashboard. The plugin's command-center guidance, `shared/command-center.md`, treats such a request as a `custom-connector` conversation, with an approval gate placed on the write. A skill is not allowed to assume on its own that such a write path exists; without one, the plugin produces content for the person to paste.